Remote clients of a self-hosted Claude Managed Agents stack on Docker Compose need a TLS proxy, placed on the Docker host, once you upgrade from 0.14.0 or earlier. Plan for the proxy as part of that upgrade. The reason is a narrower listening address in the later releases, which bind port 8400 to `127.0.0.1` and nothing else.